"Unexpected" is the first of three criteria in the Office for Human Research Protections (OHRP) definition of an unanticipated problem, as given in the template of Anthropic's clinical-trial-protocol skill. An event is judged unexpected in terms of its nature, severity or frequency. The judgment takes two things as given: (a) the research procedures described in protocol-related documents, such as the Institutional Review Board (IRB)-approved research protocol and the informed consent document, and (b) the characteristics of the participant population being studied.